How well LLMs can accomplish real-world tasks with a server is the measure of that server's quality, according to one of Anthropic's guides to building Model Context Protocol (MCP) servers. Such servers give LLMs tools for interacting with external services, so the test is whether the tools let a model complete actual work. The guide that states this measure is the mcp-builder skill, kept at `skills/mcp-builder/SKILL.md` in the anthropics/skills repository.